Late on a Friday, a sales director hopes Claude can argue a prospect out of two bad confidentiality terms, or else write a fresh agreement from scratch.

Neither job belongs to the nda-review skill in the commercial-legal plugin of Anthropic's claude-for-legal repository. The skill says of itself, "It does not negotiate. It sorts." Its purpose is fast triage of inbound NDAs into GREEN, YELLOW or RED so the team spends lawyer time only on the ones that need it. It does not draft an NDA either. When the answer is "use our paper," meaning the company's own NDA form, the user fetches that form from the team's CLM (contract management) or document system. The director can get the prospect's NDA sorted, but the negotiation and any replacement document come from elsewhere.